Priya, an IT lead at a logistics firm, has been pushing Claude Desktop settings to laptops through device management (MDM). She wants to manage them from one web page instead, and her manager asks whether the change reroutes everyone's chats.

The Enterprise Admin Console is where administrators save Claude Desktop settings that Anthropic then delivers to users' apps. Switching to it leaves the conversation path alone. Prompts, responses, and files go to the organization's inference provider, the service that serves the model, exactly as they do with MDM or a bootstrap server.

What Anthropic holds in a console deployment is the user list and the settings that administrators save. If Priya turns on usage analytics, Anthropic also holds token and session counts reported by her users' apps. She can tell her manager that chats keep going to the same provider.